**Our Claude Managed Agents costs have a nasty long tail: a handful of sessions dominate the invoice. What guardrails exist?**

Set two. The first is a Claude Managed Agents session budget, which applies to a session. Mind the unit, because the amount is in cents: "500" means $5. The second is a workspace spend limit, the backstop for all cost levers on the Claude Platform.

Agent loops with a few very costly runs are the situation that calls for both together. A session budget is a tradeoff lever, one that exchanges cost for intelligence, unlike free wins such as prompt caching. Measure its effect on your own workload when you choose the amount.